**Q: Our cloud admin wants to know which permission to grant me for Claude in Microsoft Foundry. What do I tell her, and what else do I need?**

Ask for an Azure role-based access control (RBAC) role for the Foundry resource that you create during provisioning. **Foundry User** and **Cognitive Services User** are two examples of suitable roles.

The role is one of three required prerequisites:

- An active Azure subscription
- Access to the Foundry portal at https://ai.azure.com/
- The RBAC role for your Foundry resource

A Foundry resource is the Azure object that holds your security and billing configuration, and Claude deployments are created inside it. The Azure CLI is a fourth, optional item, used to get Microsoft Entra ID tokens.